**Prompt trimming: latency lever or cost saving**

Prompt trimming, which means removing parts of a Claude API prompt that the task doesn't use, has a different payoff depending on which wait matters. If the important wait is the one before the first token, trimming is a latency lever, since uncached input tokens add to time to first token. If the important wait is the whole task, most of the time usually goes to writing output, and a shorter prompt mostly saves cost.